Adding a bucket and assigning it to a workspace happen on one page in two views. For the beta Enterprise Frontier Safeguards (EFS) on Claude Models on Google Cloud (Anthropic managed), the bucket and key go in with **Organization** selected at the top, while the EFS card, storage and key are picked after switching to the workspace. Don't expect Cloud Audit Logs to show edits to a workspace's key, storage, or Anthropic Human Review, to storage destinations, or to the policy for new workspaces. This is the Data retention page of the Claude Console, platform.claude.com/data-controls/retention.